An in-house lawyer at a lender has answered all the setup questions but does not want to wait days to learn whether the monitoring works. The cold-start-interview skill of the regulatory-legal plugin, part of Anthropic's claude-for-legal repository, tells Claude to make two offers at the end of setup. The first is to index the policy library right away, meaning the folder of internal policies that incoming regulatory changes are compared against. The second is a first feed check as a test, worded as: "Want to see what's happened in the last 30 days as a test?"

Both are offers that she can accept or decline. Accepting both gives her an indexed library and a look at 30 days of regulatory activity before the setup conversation ends.